ADITUS Evo is an MCP connector listed in the Claude marketplace at claude.com/marketplace/plugins/aditus-evo. The listing offers an "Add to Claude" option for bringing it into Claude. As a connector, its job is to link AI assistants with the ADITUS Evo platform, which handles event data. The connector and the platform behind it share the same name, ADITUS Evo.